# Code review: a class-derived tool for Claude in the Anthropic Java SDK

**Context.** The pull request adds tool use to a support application. With tool use, the model's response can carry instructions, with parameters, to call an external tool or function in place of plain text. Each tool has a JSON schema that the model relies on to decide when to use the tool and how.

**Submitted code.**

```java
public class SupportDesk {
    @JsonClassDescription("Find an order by its number")
    class FindOrder {
        @JsonPropertyDescription("The order number")
        public String orderNumber;
    }
}
```

**Comment 1 (approve the approach).** Deriving the tool from a class works. The Java SDK takes the tool name from the class name in snake case, so `FindOrder` becomes `find_order`, and the field `orderNumber` defines a parameter.

**Comment 2 (blocking).** `FindOrder` is a non-static inner class. The SDK turns tool inputs into instances of your class with Jackson Databind (`com.fasterxml.jackson.databind`), and that library can't instantiate non-static inner classes. Either move `FindOrder` to the top level or mark it `static`:

```java
public class SupportDesk {
    @JsonClassDescription("Find an order by its number")
    static class FindOrder {
        @JsonPropertyDescription("The order number")
        public String orderNumber;
    }
}
```

**Comment 3 (naming).** Because the tool name comes from the class name, renaming the class to `OrderLookup` would also rename the tool to `order_lookup`. Renaming a field changes a parameter in the same way.

**Comment 4 (suggestion).** The lookup code depends on well-formed input. Tool use offers a "strict" mode, under which the model's JSON output follows the JSON schema supplied in the input parameters. Consider it for this tool. It governs the model's output and doesn't remove the `static` or top-level requirement.